A developer is writing a terminal tool in Ruby for a translation agency. It should show the agency's Claude API message batches one screenful at a time and load the next group only when the operator presses Enter. An iterator that fetches pages on its own doesn't give him a clear place to pause.

The Anthropic Ruby SDK offers finer control over paginated list results through two methods on the page object. `#next_page?` tells whether another page exists, and `#next_page` retrieves it. A loop handles the current page's `data`, stops when nothing remains, and otherwise advances:

```ruby
anthropic = Anthropic::Client.new
page = anthropic.messages.batches.list(limit: 20)
loop do
  page.data&.each { |batch| puts(batch.id) }
  break unless page.next_page?
  page = page.next_page
end
```

His pause for the Enter key goes just before `page = page.next_page`. When no such control is needed, `auto_paging_each` does the fetching automatically.